**When watching the bucket isn't the right EFS check**

*I've verified Enterprise Frontier Safeguards before by sending test requests and waiting for new objects under `slab/`. I take it that method works for every workspace and customer?*

There are two exceptions. The usual check for Enterprise Frontier Safeguards (EFS) on Claude Platform is to send harmless test requests and look for new objects under `slab/` or `safeguards-data/slab/` in a bucket that you hold. If a different workspace is already sending data to your bucket, follow the "Check your setup" instructions in the EFS setup guide in its place. If the customer holds their own bucket, their requests go through their linked workspace, so use the check for a linked workspace.